A workflow in a local Code session that hits the Claude plan's usage limit can wait and then carry on after the reset. Claude Desktop gained this pause-and-continue behavior in v5.11492.5 on 2026-11-13. Two things had to be true for it to apply: the limit had to reset within a day, and the user had to have "Auto-continue when limits reset" turned on.